**Side by side: a PDF call and a PowerPoint call**

Pre-built Agent Skills give Claude expertise in producing documents through the Claude Messages API. Comparing two requests shows how little separates one output format from another. This Python SDK call, where `client` is an existing SDK client, generates a PDF:

```python
response = client.messages.create(
    model="claude-opus-5-6",
    max_tokens=16000,
    container={
        "skills": [{"type": "anthropic", "skill_id": "pdf", "version": "latest"}]
    },
    messages=[{"role": "user", "content": "Generate a PDF invoice template"}],
    tools=[{"type": "code_execution_20260521", "name": "code_execution"}],
)
```

The presentation version differs in two places.

| Part of the request | PDF call | PowerPoint call |
|---|---|---|
| `skill_id` | `"pdf"` | `"pptx"` |
| User message | "Generate a PDF invoice template" | "Create a presentation about renewable energy with 5 slides" |
| `tools` | code execution tool | unchanged |
| `model`, `max_tokens` | `claude-opus-5-6`, `16000` | unchanged |

After the edit, the Skill entry reads `{"type": "anthropic", "skill_id": "pptx", "version": "latest"}`. Each key carries one piece of meaning: `"anthropic"` marks the Skill as one that Anthropic manages, `"pptx"` identifies PowerPoint, and `"latest"` selects whichever version was published most recently.

The same two edits reach the other formats. Setting `skill_id` to `xlsx` yields a spreadsheet, and `docx` yields a Word document. The code execution tool stays in `tools` every time, because Skills require it.

Both prompts in the table are ordinary descriptions of a task. A prompt can state how big the result should be, as the five-slide request does, or what it should contain, as in "Create a quarterly sales tracking spreadsheet with sample data" for the `xlsx` Skill.